The AI Contribution Policy of the Model Context Protocol (MCP) project prohibits four uses of AI whether or not they are disclosed: opening overly verbose AI-generated issues that no human has edited, posting AI-generated messages in the contributor Discord server, posting AI-generated comments or replies in public issues, pull requests or discussions, and posting AI-generated multimedia such as images, audio and videos. Any of these can result in a ban from the `modelcontextprotocol` organization and its community spaces, up to and including a permanent one.